**Asynchronous processing with the Claude Message Batches API**

The Message Batches API on Claude Platform accepts many Messages API requests at once and works through them asynchronously. Its endpoint is `POST /v1/messages/batches`. A batch is the collection of requests submitted together, and the work in it is billed at 50% of standard prices. The caller gives up an immediate reply and collects the answers later.

Three kinds of limit shape how a batch is used. The first is size: one batch holds up to 100,000 requests or 256 MB. A workload of 250,000 short prompts therefore needs at least three batches, and a workload of large requests may reach the 256 MB ceiling well before it reaches the request count.

The second limit is processing time. Most batches complete within 1 hour, and the maximum is 24 hours. An application can expect the shorter figure in the usual case, but its schedule has to tolerate the longer one.

The third limit is retention. Results stay available for 29 days, and that period is counted from the creation of the batch. A batch that takes most of a day to finish has already used part of its window by the time its results can be read.

A team that summarizes 60,000 documents each night shows how these figures combine. The job fits in one batch if it stays within 256 MB, costs half the standard price, will probably finish inside an hour, and leaves 29 days from submission for collecting the output.